**Q: Do we need a bootstrap server just to set our deployment's display name in Claude Desktop, or can MDM handle it?**

MDM (device management) can handle it. Among its changes for third-party (3P) deployments, Claude Desktop v1.25927.0 (2026-08-04) widened where three keys can be delivered from: `deploymentDisplayName`, `deploymentDisplaySubtitle`, and `claudeAiImport`. After that release, all three accept values from MDM and from a local configuration file, as well as from a bootstrap server. The two display keys set the deployment name and the optional subtitle shown in the account menu and sidebar, so you can push both through your MDM profile or a local file.